A fitness-coaching app on the Claude API borrowed Claude Opus 4.7 for one reply. Because that model rejects `role: "system"` messages, the app stripped them and folded their instructions into the top-level system prompt. It then saved that modified version, and the next request to its usual model, which accepts such messages and has preserved thinking, got a 400 error.

Preserved thinking ties each thinking block (earlier reasoning sent back) to the `system`, `tools`, and messages before it, and the prefix check fails when they differ. On returning to a model that accepts `role: "system"` messages, send the full stored history again with the original system prompt and tools.

The detour itself was fine. On the Claude API, these temporary changes are safe on models without preserved thinking, because the check skips those models and their blocks. The mistake was keeping the changes afterward.